**Questions and answers about the Contentsquare plugin for Claude**

*Does Contentsquare require tagging?*
Its Claude marketplace listing says that no tagging is needed. The same listing states that every user action is captured automatically by Contentsquare and analyzed retroactively.

*Which tools mention errors?*
Four tool names do. Three of them are top-error tools: `getTopErrorsByImpactOnGoal`, `getTopErrorsByMissedOpportunity` and `getTopErrorsBySessionsWithErrors`. The fourth, `getTopPagesBySessionsWithErrors`, shares the sessions-with-errors criterion but names pages as its subject.

*Is there a tool that refers to lost conversions?*
Yes. The plugin includes `getTopPageGroupsByLostConversions`, which names page groups as its subject.

*What search tools does the plugin have?*
There are three, named for segments, goals and mappings: `searchSegments`, `searchGoals` and `searchMappings`. Alongside them the plugin lists `list-projects` and `getPageGroupsForMapping`.

*How many recommendation tools are there?*
The plugin has four. They are `recommendSegments`, `recommendPageGroups`, `recommendGoals` and `recommendMappings`.

*Which tools have "goal" in their names?*
Three of them do, each from a different family. `searchGoals` is a search tool, `recommendGoals` is a recommendation tool and `getTopErrorsByImpactOnGoal` is a top-error tool.

*Which tools have "mapping" in their names?*
Mappings also appear three times, in `searchMappings`, `recommendMappings` and `getPageGroupsForMapping`. Segments appear in just two names, `searchSegments` and `recommendSegments`.